Classmethod is a Japanese cloud integrator listed in the Claude Service partners directory on claude.com with two labels: the Preferred tier and Reseller. Its listing gives its areas of expertise as AWS (Amazon Web Services), big data, mobile and AI. The services it delivers are consulting, design and development.